A fitness-app founder wants his agent's weekly summary delivered to his team's Slack. He asks whether that will work in the first build. The launch-your-agent skill, a Claude Code skill in anthropics/launch-your-agent for Claude Managed Agents, names the connector route openly and states the guardrail: drafts-only output plus an `always_ask` gate. Slack and email both take real setup, meaning an app, OAuth or a webhook, plus a vault. For that reason the skill's default is to mock the connector in v0, the first version, and wire it for real in v1. The default can be overridden. If he says he wants Slack wired now, the skill does it, pulling the latest connector docs first. A connector that the core job needs, with its credential on hand, belongs in v0.